# Review comments: plan to move an agent app to the Claude Agent SDK

The plan under review ports an internal assistant from the OpenAI Agents SDK to the Claude Agent SDK. Each comment points to a recipe in the Claude Cookbook (platform.claude.com/cookbook).

**Plan item: "Work out the concept mapping ourselves."**
Read "Migrating from the OpenAI Agents SDK" (March 2026) first. It ports an app between exactly these two SDKs and maps tools, guardrails, sessions, and handoffs, all through one expense-approval agent. Please list which of those four primitives our app uses.

**Plan item: "Tool catalog will grow to thousands of entries; approach to be decided."**
There is a recipe for that scale. "Tool search with embeddings" (November 2025) relies on semantic embeddings for dynamic tool discovery, so that tools are found by meaning. Add it to the options.

**Plan item: "Deal with long conversations later."**
Decide now, since these workflows run long. Compaction compresses conversation history to manage context limits, and two recipes cover it. "Automatic context compaction" (November 2025) compresses history automatically in long-running agentic workflows. "Session memory compaction" (January 2026) provides instant compaction through background threading and prompt caching. State which behavior we need.

**Plan item: "Someone copies cost numbers into a sheet each month."**
This can be scripted. The "Usage & cost Admin API cookbook" (August 2025) demonstrates programmatic access to Claude API usage and cost data via the Admin API, along with analysis of that data.

**Verdict:** revise these four items and resubmit.